Demetrius, a site reliability engineer, notices that a brief Postgres interruption makes his Claude apps gateway report that it isn't ready. He had been thinking of writing a wrapper health check that ignores short database blips.

The gateway can do this without a wrapper. `/readyz` is the endpoint where it reports readiness, and `readiness_grace_seconds` in the `store` block of `gateway.yaml` decides how many seconds that endpoint goes on reporting ready after Postgres stops answering. The default is `0`, meaning no grace period. Accepted values are whole numbers from `0` to `3600`. The gateway server must run Claude Code v2.1.282 or later to use the field. Demetrius reads the gateway's "Outage behavior" guidance, which covers how to pick a value, and then configures one:

```yaml
store:
  postgres_url: ${GATEWAY_POSTGRES_URL}
  readiness_grace_seconds: 30
```